`AnthropicVertex` is a client class in the Anthropic Python SDK that is designed specifically for Google Cloud's Vertex AI. You import it from the `anthropic` package, after installing the SDK with the `[vertex]` extra, and create an instance with a region and a project ID:

```python
from anthropic import AnthropicVertex

client = AnthropicVertex(region="global", project_id="your-project-id")
```

In this example the region is `"global"`, and `"your-project-id"` is a placeholder for your real Google Cloud project ID. The resulting `client` object is what you use to send requests to Claude through Vertex AI.